**Some chats in my Compliance API listing have a blank name. Is that a bug, or does it mean something?**

Check `deleted_at` on those records. In the response of `GET /v1/compliance/apps/chats`, `deleted_at` is either null or a date-time string, and for a deleted chat it holds the time of deletion. Whenever `deleted_at` is set, the chat's `name` is empty and its `tags` map is empty too, so a blank name on a deleted chat is expected.

To detect deletion, test `deleted_at` itself. An empty `tags` map is a poor signal, because it is also empty when the chat has no tags, while the chat is in a project, or when its tags aren't served.